**System instructions in the Messages API: two locations**

A system instruction has two possible homes in a Claude Messages API request, and its start time picks between them.

| Should apply | Location | Availability note |
| --- | --- | --- |
| From the first turn | Top-level `system` field | Ruby: `system_`; C# and Go: `System` |
| Partway through a conversation | Message with `"role": "system"` | Supported models only; placed right after a user turn |